**A colleague told me the Markdown to Word plugin in the Claude marketplace comes from an outside developer whose identity Anthropic has checked. Did she have that right?**

She did. The Markdown to Word plugin is made by Pagespool, and its developer tier on the marketplace listing is Verified. The listing explains the tier in these words: "Verified plugins come from developers whose identity Anthropic has verified." So the label concerns who the developer is: Pagespool is the maker of this plugin for converting Markdown into Word documents, and Anthropic has verified Pagespool's identity.